**Code review: wrong identifier in Claude Tag bundle lookups**

A pull request used the Anthropic TypeScript SDK's beta organization methods to read a domain, read a target and remove that target from a Claude Tag bundle. Domains and targets are collections nested under a bundle, and `params` stands for each call's parameters. The submitted code:

```ts
const domain = await client.beta.organization.claudeTag.bundles.domains.retrieve(bundleID, { ...params });
const target = await client.beta.organization.claudeTag.bundles.targets.retrieve(bundleID, { ...params });
const gone = await client.beta.organization.claudeTag.bundles.targets.delete(bundleID, { ...params });
```

**Comment on all three lines.** Each call passes `bundleID` first, which follows the order of the URL and not the method signature. In `bundles.domains` and `bundles.targets`, only `create` and `list` lead with `bundleID`. Single-item methods lead with `domainID` or `targetID`, although {bundle_id} also appears in their paths.

**Line 1.** `domains.retrieve` expects `domainID`. It issues GET /v1/organizations/claude_tag/bundles/{bundle_id}/domains/{domain_id}, and `domain` will be a `BetaClaudeTagBundleDomain`.

**Line 2.** `targets.retrieve` expects `targetID`. The request is GET /v1/organizations/claude_tag/bundles/{bundle_id}/targets/{target_id}, returning a `BetaClaudeTagBundleTarget`.

**Line 3.** `targets.delete` also expects `targetID`. It sends DELETE to that same target path. Note that `gone` is a `BetaClaudeTagDeletedBundleTarget`, a different type from the value on line 2.

Requested change:

```ts
const domain = await client.beta.organization.claudeTag.bundles.domains.retrieve(domainID, { ...params });
const target = await client.beta.organization.claudeTag.bundles.targets.retrieve(targetID, { ...params });
const gone = await client.beta.organization.claudeTag.bundles.targets.delete(targetID, { ...params });
```